**Q: We get our Claude models through a third-party provider. Is the Claude Security plugin for Claude Code just another way to open the hosted Claude Security, or is it something we should look at?**

It's a separate feature, and your situation is one it was made for. The Claude Security plugin for Claude Code is based on the same technology as Claude Security, the hosted vulnerability scanner in beta on Enterprise plans, but it is distinct from it.

The plugin is meant for three kinds of users: those who want to integrate the scanner directly into their workflows without relying on Anthropic's hosted agent infrastructure, those with Zero Data Retention (ZDR) requirements, and those who need model access through a third-party provider. You fall in the last group.